`docker compose -p "${NEW:?}" logs mcp-proxy` prints the proxy log of the new Compose project, named in `NEW`, and it is the log to watch when testing a no-gap change to a Claude Enterprise MCP tunnel on Docker Compose. Both projects are running at that stage and either may take a call. Keep making tool calls from Claude until this log shows `request completed` with status `200` or `202`. Leave the first project running if any call fails.